Before upgrading a school-bus routing assistant, its developer reviewed how the backend builds Claude API requests. It regenerates the system prompt, prunes tools and shortens old messages on every turn, and she wanted to know which models would object.

Preserved thinking applies to Claude Fable 5.1 and 5.2, Claude Mythos 5.1 and 5.2, Claude Opus 5.5 and 5.6, Claude Sonnet 5.5 and 5.6, and Claude Haiku 5.5. On these models, changing the system prompt, the tools or an earlier message can make the thinking after it invalid. The request then fails the prefix check and can get a 400 error.

All three habits are risks, and one approach replaces them. The backend leaves everything already sent as it was, adds any update to tools, instructions or context at the end of the conversation, and keeps that update there on later requests.